**CostBasisCalculator and CostBasisManager in TRES Finance**

CostBasisCalculator and CostBasisManager make up the TRES Finance calculation engine, which runs server-side according to the tres-cost-basis skill of the TRES Finance plugin for Claude Code. The skill can trigger the engine and read its results. It cannot control the internal calculation flow, caching or S3 queue persistence. The skill also states that the way cost basis is carried over between wallets in internal transfers is automatic and not configurable per transaction via the API.